**Three levers for long Claude agent loops**

Context editing, compaction and the client-side prune all target bulky results that accumulate over a long agent loop on the Claude API. The first two run server-side. The third is done by the application at natural boundaries and is gated on whether the model runs the preserved-thinking check. None of them fits a short loop or a task that still needs the cleared content. Each also has a caching price: any edit breaks the prompt cache from the edited point onward.